`phone:write:admin` is the Zoom classic OAuth scope that covers emergency-related Zoom Phone APIs in the classic scopes reference of the Zoom plugin for Claude (anthropics/knowledge-work-plugins). For addresses, it is associated with "Add an emergency address" and "Delete an emergency address". For locations, it is associated with "Batch add emergency service locations", "Update emergency service location" and "Delete an emergency location".